"Why we're excited about them" is an example of asking Claude Cowork for personalized content in an offer-package prompt. Including it among the topics of the HTML deck for the offer call pulls specifics from the candidate summary, a file in the working folder, into the screenshare. The call then opens on what the candidate brings rather than on a generic pitch.